**Glossary: async tools beside server-side calls on the Claude Messages API**

**Running result.** A `tool_result` block with `status: "running"`. It makes a slow custom tool call async, so Claude continues while the application does the work. No beta header of its own is needed.

**Late result.** A further `tool_result` for the same call, sent when the outcome is ready. It doesn't need a message to itself. It can sit beside the final result for a call from Claude's code, or beside the answers to a `stop_reason: "tool_use"` response that has a pending server-side call.

**Pending server-side call.** A `server_tool_use` block (server tool) or `mcp_tool_use` block (MCP connector) whose `id` no later block of that response uses as `tool_use_id`. The API executes the call when the application sends the next request. This Python function finds such calls in a response's blocks, given as dictionaries:

```python
def pending(blocks):
    found = []
    for i, block in enumerate(blocks):
        if block["type"] in ("server_tool_use", "mcp_tool_use"):
            answered = {b.get("tool_use_id") for b in blocks[i + 1:]}
            if block["id"] not in answered:
                found.append(block)
    return found
```

**Wait call.** Claude's call to the wait tool, made when it has nothing to do or say until a result arrives. The application usually leaves it unanswered while the work runs. The exception is a `tool_use` response for which `pending()` returns something: holding the wait call there postpones the next request, and the server tool or MCP connector call with it.

**Programmatic call.** A `tool_use` block whose `caller` field names code execution, which means that Claude's code issued it through programmatic tool calling. A running result isn't allowed for it. The application must answer with a final result.